Writing, moving or deleting shortcuts (`.lnk`) and system files on Windows prompts a question from Bash commands as of Claude Code 2.1.341. The release added a second Windows safeguard, tied to the risk of `rm` deleting the wrong files: Bash refuses most commands in which a hook has doubled the backslashes. The advice is to remove any `PreToolUse` hook that does this, since version 2.1.340 made it unnecessary.